Two rival retailers had both given their staff AI tools, yet a strategy consultant noticed that one kept widening its lead. He wanted to explain the gap to his client. Anthropic's April 30, 2026 article "Building AI agents for the enterprise" offers an account. According to Anthropic, the enterprises pulling ahead are embedding agentic AI, meaning AI that works through agents, in three places: how employees work, how processes run, and what products are possible. Anthropic also said these companies are encoding institutional knowledge into systems that compound over time, and that they are seeing returns that are difficult for competitors to replicate. The consultant presented this as Anthropic's claim and checked his client against each of the three places.